**Q: A coworker's AWS code uses `claude-opus-5-6` and mine uses a longer string with `global.anthropic` in front. Which of us has it wrong?**

A: Possibly neither, because AWS offers Claude Opus 5.6 through two separate platforms, each with its own model ID:

| Platform | Model ID |
| :-- | :-- |
| Amazon Bedrock (bedrock-runtime) | `global.anthropic.claude-opus-5-6` |
| Claude Platform on AWS | `claude-opus-5-6` |

Your prefixed string is the right one for Amazon Bedrock's bedrock-runtime. Your coworker's short string is the right one for Claude Platform on AWS, where it matches the Claude API's ID. Confirm which platform each codebase calls. As cloud platform users, you should both also check the model-specific data retention requirements for Claude Opus 5.6.